An invoicing tool for freelancers sees the same error string, `invalid_scope`, in two parts of its Claude login code, and one catch-all handler treats them alike. The fixes differ, depending on which request failed.

Signing in with Claude, a Beta Service, uses this error in two ways. From the pushed authorization request (PAR) endpoint or the token endpoint, `invalid_scope` means that the requested scope isn't allowed for the app. The developer turns the scope on from the app's **Permissions** tab or stops requesting it.

On a refresh, `invalid_scope` means that the request asked for a scope the person didn't approve. Suppose a freelancer approved `openid` and `offline_access`, and the refresh also asks for `email`. The tool should send only approved scopes, or leave out `scope`, which returns every approved scope that's still on for the app.